A code-review bot runs on Kubernetes, where the cluster periodically replaces the identity token mounted in the pod. The developer wrote a script that restarts the bot whenever the file changes, fearing it would keep sending a stale token to the Claude API.

The script is unnecessary. With Workload Identity Federation, the Anthropic SDK exchanges the workload's JWT for a short-lived Anthropic access token, and it rereads the file named by `ANTHROPIC_IDENTITY_TOKEN_FILE` on every exchange. Rotated projected tokens are picked up automatically. Kubernetes service-account tokens, for example, rotate well before their `exp` (expiry) claim.

The developer points `ANTHROPIC_IDENTITY_TOKEN_FILE` at the projected token, injects `ANTHROPIC_FEDERATION_RULE_ID`, `ANTHROPIC_ORGANIZATION_ID`, `ANTHROPIC_SERVICE_ACCOUNT_ID` and `ANTHROPIC_WORKSPACE_ID`, and constructs the client with no arguments. In the Python SDK:

```python
from anthropic import Anthropic

client = Anthropic()
```